Link, wait, then configure: a company serving Claude to customers follows that sequence to cover its own employees with safeguards. It first creates or links the staff organization in the Verification Portal, knowing the link is permanent. Next, it lets any copy of Legacy zero data retention (Legacy ZDR) finish. Only afterwards does it move to a new workspace in that internal organization and set up Enterprise Frontier Safeguards (EFS), which is in beta.